`client.messages().create(params)` is the call that sends a message to Claude in the Anthropic Rust SDK (the `anthropic` crate, public beta). The client comes from `Client::from_env()`, which reads `ANTHROPIC_API_KEY`. The parameters come from `MessageCreateParams::new`, here given `Model::ClaudeOpus5_6`, one user message and `1024`. The call is async, so the example runs inside `#[tokio::main]`, and `message.text()` yields the reply.

```rust
use anthropic::{
    Client,
    types::messages::{MessageCreateParams, MessageParam, Model},
};

#[tokio::main]
async fn main() -> anthropic::Result<()> {
    let client = Client::from_env()?; // reads ANTHROPIC_API_KEY

    let params = MessageCreateParams::new(
        Model::ClaudeOpus5_6,
        [MessageParam::user("Hello, Claude")],
        1024,
    );
    let message = client.messages().create(params).await?;

    println!("{}", message.text());
    Ok(())
}
```